**`anthropic-version` and `anthropic-beta` on Retrieve a Memory Version**

`anthropic-version` and `anthropic-beta` are the two optional headers accepted by the Retrieve a Memory Version endpoint, which returns one entry from a memory's change history in the beta Claude API on Amazon Bedrock. `anthropic-version` is a string, and `anthropic-beta` is an array of `AnthropicBeta` values. The endpoint's example curl request sends both, with these values:

```bash
-H 'anthropic-version: 2026-10-21' \
-H 'anthropic-beta: managed-agents-2026-04-01'
```